`org_sso_seat_tier_assignment_toggled` is an activity type in the Claude Compliance API activity feed, returned by `GET /v1/compliance/activities`. It records that an organization's SSO seat tier assignment was toggled. Two fields describe the switch. The boolean `enabled` reports whether SSO seat tier assignment is enabled once the change has been made. The field `previous_enabled` reports whether it was enabled before the change; it is optional and can be null. The response object for this type is named `OrgSSOSeatTierAssignmentToggled`.